**Q: A perf column in my eval table is all zeros (claude-api skill, full viewer, `/claude-api build-eval`). Can I report that number?**

Don't report it, because nothing was measured. In the full eval report, a perf (performance) column filled with `0` or `$0.000` means that the eval runner didn't emit that field. Every perf column should carry a non-trivial value, so a cost column of `$0.000` on every row signals missing data and says nothing about what the run cost. Update the runner to emit the field, then rebuild the report from `.claude/hillclimb/<flow>/`. Scan all the perf columns for this pattern before you hand `report.html` over.